**Changing Claude Code policy centrally, with no per-machine work**

If the goal is to edit Claude Code policy for a claude.ai organization in a single location and leave individual machines alone, set it in the claude.ai admin console or on a Claude apps gateway that you host yourself. Claude Code retrieves the policy when it starts, then checks again once an hour. This delivery mechanism is named server-managed settings.